Exposure dollars in the fraud-detection skill of Anthropic's anthropics/healthcare repository rest on the CMS Physician Fee Schedule RVU file. Locating that file takes a fresh look at the PFS RVU page, because the name `rvu{yy}{q}-updated-MM-DD-YYYY.zip` ends in a date that cannot be predicted. The skill's reference guide lists the cadence as "annual+". After ingestion, the file's contents are available to the skill as the `pfs` table.